A public library's staff run a Python script that asks Claude Opus 5.5 for a long monthly reading guide. They sit at the terminal until it finishes and would accept a higher price for a shorter wait. The developer expects to need a different client or method.

Fast mode needs neither. In the Python SDK it is an ordinary Messages call with one more argument, `speed="fast"`, which gives up to 2.5x higher output tokens per second at premium pricing:

```python
client = anthropic.Anthropic()

response = client.messages.create(
    model="claude-opus-5-5",
    max_tokens=4096,
    speed="fast",
    messages=[
        {"role": "user", "content": "Write a reading guide on seafaring novels"}
    ],
)

for block in response.content:
    if block.type == "text":
        print(block.text)
```

The loop walks the content blocks of the reply and prints those whose type is `"text"`. Microsoft Foundry is the exception to this pattern: there, `speed` is left out and requests go to a deployment of `claude-opus-5-5-fast`.